Narrowing a safety enforcement action from an entire organization to a single end customer requires Anthropic to know whom each request serves. Resellers of Claude API access and operators of gateways or platforms got a way to say so on October 20, 2026: user profiles, with `/v1/user_profiles` endpoints that the `ant` CLI and the SDK support. Checking the outcome followed on October 21, 2026. Whether a customer has been banned or restricted shows in the two profile fields added then, `enforcement_actions` and `enforcement_status`.